**Claude used to send several tool calls at once in my app. After I refactored how results go back, that stopped working properly. Where do I look?**

Look at the refactored result formatting first. The behavior you had is Parallel Tool Use, the Claude API term for several tool calls in one response. It comes with result-formatting rules that must be followed to keep parallel calls working, so a change to how your code returns tool results is the natural suspect. Compare the new format with those rules. Check your configuration too: parallel calls can be disabled, so confirm that the refactor didn't switch them off.